AWS Startup Advisor is a plugin in the Claude marketplace on claude.com that works inside a coding assistant, and migration is among the tasks its listing claims for it. The listing says that the plugin can migrate a user from any of four named platforms: Azure, Google Cloud, Heroku or Render. This capability sits alongside the plugin's architecture recommendations in the same description.